Kenji built an MCP server that exposes his company's inventory data, and he wants coworkers using Claude in Excel to sign in with their usual Microsoft work accounts. His first plan was to name Microsoft Entra ID as the server's authorization server.

That can't work with the Claude for M365 Office add-ins. Their OAuth sign-in needs a `registration_endpoint` that accepts dynamic client registration for a public client with no secret, and Entra ID doesn't offer dynamic client registration.

Kenji instead runs his own authorization server that meets the add-in's OAuth sign-in requirements, including HTTPS, open registration, CORS, and accepting the redirect URI `https://pivot.claude.ai/auth/gateway-callback`. Its authorization endpoint redirects users to Entra ID, and his server then sends the browser to the redirect URI and issues the tokens. If the MCP server publishes protected-resource metadata, it must name this authorization server.